# Decision guide: how far to lock down files and batches on Claude Platform on AWS

IAM `Deny` statements let you remove file and batch features from a single workspace on Claude Platform on AWS. Two levels are available, and both scope the statement to the workspace ARN.

**Does the workspace handle Zero Data Retention (ZDR) data that must not persist server-side?** That is the case where this kind of feature lockdown is useful. Choose a level by what has to be blocked.

**Is stopping new uploads and new batches enough?** If so, deny `aws-external-anthropic:CreateFile` and `aws-external-anthropic:CreateBatchInference`. File upload and batch submission are then blocked on the workspace, while synchronous inference through `POST /v1/messages` is unaffected by the denial. This level has a limit: it reaches creation only. A principal whose other policies allow it to fetch, list, cancel or delete these resources is not stopped, because an action missing from the Deny statement is not denied by it.

**Must the workspace never hold files or batches?** Use the complete lockdown. Keep the two create actions and add seven more, all with the `aws-external-anthropic:` prefix:

| Resource | Additional actions to deny |
| --- | --- |
| Files | `GetFile`, `ListFiles`, `DeleteFile` |
| Batches | `GetBatchInference`, `ListBatchInferences`, `CancelBatchInference`, `DeleteBatchInference` |

Two of these reach content as well as metadata. `GetFile` authorizes downloading file bytes, and `GetBatchInference` authorizes downloading batch results.